**Q: So if I have Claude Security scan only my changes, an old bug somewhere unrelated is out of scope, right?**

Right. For a changes or commit scan, the report from the Claude Security plugin for Claude Code says that the change was reviewed rather than the repository. It also says that a flaw the change takes no part in is outside this review's scope and is left to a scan of the codebase. Every entry of `coverage.preExisting` is still listed, as a candidate the panel judged real but predating the change. The same part of the report gives how many researchers were dispatched and returned, plus `coverage.researchEffort`. The plugin's report spec cautions that this is the effort asked for, not measured, because the model's runtime may apply its own.